A consulting firm wants an inventory of where Claude is set up in Slack, and an analyst currently compiles it by clicking through screens. Terraform data sources can read this instead. For Claude Tag (beta API, Claude Enterprise organizations only), the Anthropic provider has four pairs:

| Singular | Plural |
| --- | --- |
| `anthropic_beta_claude_tag_slack_channel`: one channel | `anthropic_beta_claude_tag_slack_channels`: channels set up in a workspace |
| `anthropic_beta_claude_tag_slack_workspace`: one workspace | `anthropic_beta_claude_tag_slack_workspaces`: your workspaces that are set up |
| `anthropic_beta_claude_tag_bundle`: one Bundle | `anthropic_beta_claude_tag_bundles`: the organization's Bundles |
| `anthropic_beta_claude_tag_bundle_target`: one target | `anthropic_beta_claude_tag_bundle_targets`: a Bundle's targets |

A Bundle target attaches a Bundle to a channel or workspace. The plural sources build the firm's inventory, and the singular ones fetch a specific item.